**`distinct_user_count`** is a numeric field in each row from the Claude API's beta Get Skill Usage endpoint, `GET /v1/organizations/analytics/skills`. It reports how many distinct users used the skill on the requested day. In date-range mode, which `starting_date` enables, the field covers the requested window and is recomputed as an exact distinct count over that window. It is never a sum of per-day values. Only explicit activations of a skill count as use. The endpoint serves Claude Enterprise organizations and requires the `read:analytics` scope.